**Self-test: pod statuses in an unfinished MCP tunnel rollout**

These questions cover a Claude Enterprise MCP tunnel installed with Helm under the name `mcp-tunnel` (for a research preview tunnel, release 3.0.0 or later). Each status is that of a new pod.

**1. The old pods still serve traffic. Can the fix wait?**
No. They serve only until they restart, so correct the rollout immediately.

**2. `CreateContainerConfigError`?**
Confirm that `tunnel.connectTokenSecret` names a Secret and that the Secret has a `connect-token` key.

**3. `Init:0/1`?**
See whether the server certificate's Secret, or one of its keys, is missing. If so, run setup again or create `tunnel-tls` again.

**4. `Pending`?**
A rollout adds a pod, so verify that the cluster has room for it.

**5. How do `Init:CrashLoopBackOff` and `CrashLoopBackOff` differ?**
The first, like `Init:Error`, is read with `kubectl -n mcp-tunnel logs <pod> -c check`. A certificate error there sends you to the causes of `tls handshake failed`, and any other error names a value to correct and apply. The second is read with `kubectl -n mcp-tunnel logs <pod> -c tunnel-client --previous` and again with `-c mcp-proxy`, followed by correcting the named value and applying the change.

**6. `Running`, but not Ready?**
Check both the tunnel client's connection and whether the tunnel is at capacity. The client's `doctor` command tests the connection, and you fix the check that fails:

```bash
kubectl -n mcp-tunnel exec <pod> -c tunnel-client -- \
  /tunnel-client doctor --config /etc/tunnel-client/config/tunnel-client-config.yaml
```

**7. A status not listed here?**
Correct whatever `kubectl -n mcp-tunnel describe pod <pod>` names, and then apply the change.